**Briefing: four safeguards Anthropic recommends for every Claude computer use deployment**

Prompt injection means adversarial instructions planted in content an agent encounters. Anthropic offers classifiers that detect it, but its May 2026 article "Best practices for computer and browser use with Claude" states that "classifiers are one layer of defense, not a complete solution." Four practices apply whether or not classifiers are in use.

**Confirmation.** Before anything irreversible, the agent should stop and get the user's approval. Anthropic's examples are submitting forms, making purchases, sending messages and modifying data. It ranks this human-in-the-loop step as the single most effective mitigation, however well the classifiers perform.

**Permissions.** An agent should be able to do only what its workflow requires. A workflow with no file downloads should grant no download access, and one that sends no email should expose no email client. In Anthropic's view, shrinking the blast radius of a successful injection matters as much as preventing the injection.

**Logs.** Developers should record the full sequence of the agent's actions, with screenshots at each step. Such a record supports three things: detecting anomalous behavior, auditing what happened when something goes wrong, and building a feedback loop that makes the system more robust over time.

**System prompt.** All web content should be treated as untrusted. The system prompt should draw a clear line between the user's instructions and material found during the task. It should also remind the model that text on web pages, in emails or in application UIs does not come from the user and should not be treated as instructions.